A freelance translator works across several iPhone apps all day and dislikes leaving them just to ask Claude about one idiom. His habit is to copy the phrase, switch to the Claude app, paste it, and switch back.

The "Ask Claude" intent in Claude for iOS removes the need to open the app. It is a standalone feature for asking Claude questions or giving it tasks, and it works on its own without building a shortcut first. The intent is reachable from four places: Spotlight search, Siri, the Share menu, and any app that supports iOS intents. For the idiom, he can select the text and send it to Claude through the Share menu.

The intent is available on iOS 18 and above, and messages sent through it count toward his overall usage limit.